The Zip plugin for Claude, which links Claude to a user's account on the Zip procurement platform, reports on where purchase requests stand. Users can check a request's status, see who has approved it and find out what is still pending. Its Claude Marketplace listing also names a second approval feature: users can review their own pending approvals.